Amara, an operations analyst on a Claude Team plan, uploaded several spreadsheets and a supplier contract to a chat, and Claude turned them into a cost comparison. She wants colleagues to see the comparison itself, since pasted screenshots keep going stale.

The comparison is a chat artifact, the legacy kind made in a chat. On Team and Enterprise plans, she shares it by opening the artifact, clicking "Share," and then clicking "Share & copy link." Before she does, she should look at what else the chat holds. Sharing an artifact made in a chat also gives viewers access to that chat's attachments and files, so her colleagues could reach the contract and spreadsheets too. Amara checks for sensitive documents first. The link opens for users in her organization, not for outsiders.